Can the executor model's conversation still be cached once advice from a stronger model sits in the middle of it? With the advisor tool, in beta on the Claude API, it can. The executor always sees plaintext advice in its prompt, so a client that got `encrypted_content` and a client that got `text` observe identical caching behavior. This is a separate layer from the tool definition's `caching` field, which concerns the advisor model's own transcript. For the executor side, put a `cache_control` breakpoint after the `advisor_tool_result` block in a later request.